Before launch, a telecom's billing-support bot goes through a release checklist with two blanks for every dependency: maturity level and interface used. One dependency is the step that folds a subscriber's long dispute thread into a summary. The bot runs Claude Sonnet 5 on Google Cloud in one market and on Microsoft Foundry in another.

That step is on-demand compaction, and both markets get the same entries. Its status is Beta on Claude Models on Google Cloud (Anthropic managed and Google managed) and on Microsoft Foundry (hosted on Anthropic and hosted on Azure). The API listed as supporting it is the Messages API.

In practice, the bot sends a Messages API request with `"compaction": {"type": "summarize"}` and the `compact-2026-09-04` beta header, receives a signed `compaction` block, and keeps sending the header on every later request that carries the block. Claude Sonnet 5 is listed on all four offerings.